**I've been working with the Claude API's beta User Profiles endpoints, and I only want to swap the storage bucket for one region on Google Cloud's Agent Platform. I'm assuming the update call is partial, so my other regions won't get reset if I don't resend them. Is that right?**

Yes. The Update Google-Managed Data Controls endpoint, in the beta User Profiles Providers group, leaves every control and region that you omit from the request as it was.

```
POST /v1/user_profiles/{user_profile_id}/providers/google/data_controls
```

With this call you can turn a control on or off, or change the encryption key or storage bucket set for a region. A request that names only the one region's bucket changes that bucket, and the profile's other regions and controls keep their current settings.